**Who's actually allowed to move a design system from claude.ai/design into Claude? Does an admin have to do it?**

Usually there are two routes, and they match how projects move. The owner of a design system can move that design system from standalone Claude Design to Claude, or an owner of your organization can move everything at once. One exception applies: in an organization with the HIPAA-ready configuration, design systems move only when an Owner or Primary Owner uses "Move everything," so individual design system owners can't move theirs on their own.